# Prompt Review: Asking Claude to Chart a CSV

A researcher uploaded survey responses to the Claude app and drafted this request:

```
Give me a correlation matrix for this data.
```

**What the draft gets.** It asks for a correlation matrix, the grid relating every pair of variables, and nothing more. Reading that grid is left entirely to the researcher.

**Suggested revision:**

```
Show me what this data is telling me. I'm looking for the strongest relationships in here. Can you give me a correlation matrix and let me click into any pair to see the scatter? Flag anything that surprises you. Don't hold back on making this readable; I'm presenting this to a committee.
```

**Comment 1: ask for a read.** The sentence "Flag anything that surprises you" brings interpretation along with the chart. Claude says which cells deserve attention and which run against the expected story. If the line is omitted, the matrix arrives and the researcher does the reading alone. The flags remain a starting point that the researcher must check, because a striking cell may be real, a confound or a quirk of the sample.

**Comment 2: say who will look at it.** The draft names no audience. The revision mentions a committee, and naming the audience affects how much the chart's labels assume.

**Comment 3: ask for the interaction.** The revision states outright that the researcher wants to click into any pair and see its scatter plot.

**Comment 4: reuse the pattern.** Charting data and asking for surprises is not limited to surveys. It works on any data someone is about to write about, such as results ahead of a report or exported analytics ahead of a status doc.